A bike-share company's maintenance-scheduling agent is due for an upgrade. Its developer has the current release's folder and the new release's folder side by side, and has already started copying setting changes into both "to keep them in sync." The plan is to do the remaining preparation after taking the service down.

Self-hosted Claude Managed Agents sets a different default for the extra upgrade work that particular setups need, such as customized Kubernetes or Docker Compose deployments. That work happens while the old release is still running, and settings change only in the new release's files. The developer should therefore undo the edits in the current folder and finish the preparation before any shutdown.

This is a default and not an absolute rule. When the instructions for a specific case give a different timing or name other files, those instructions take precedence for that case.